A deployment script for a weather-alert service is written in shell, and no SDK is installed on the build machine. The engineer wants it to print the limits of the Claude model that the service uses before each release.

The Claude Models API is reachable over raw HTTP. The model ID goes at the end of the `/v1/models/` path, and the request carries two headers: `x-api-key` with the API key and `anthropic-version`. For Claude Opus 4.8:

```bash
curl https://api.anthropic.com/v1/models/claude-opus-4-8 \
  -H "x-api-key: $ANTHROPIC_API_KEY" \
  -H "anthropic-version: 2026-10-21"
```

The JSON response contains `id`, `display_name`, `max_input_tokens`, `max_tokens` and `capabilities`. The context window is in `max_input_tokens` and the output limit is in `max_tokens`, while `capabilities` holds nested entries that report feature support through `supported` values.